**Gaps shared by every "Build an async tool loop" program**

The tutorial programs in "Build an async tool loop" have the same omissions as the sample Python loop for async tools on the Claude Messages API, whichever language you pick. None of them covers:

- progress updates from a call that is still running
- user messages after the first one
- recovery once a request has failed past the SDK's retries
- the cases for server tools, the MCP connector and programmatic tool calling
- settings such as the `thinking` parameter and `fallbacks`